`po_raised` is a required boolean on the selection record in Anthropic's claude-for-manufacturing plugin, the record written when a buyer chooses among supplier bids. From the `supplier-quote-request` skill its value is always `false`. The supplier-bid contract gives the reason: a purchase order (PO) is raised by the buyer in the ERP, which it names as NetSuite or Infor M3.

```yaml
po_raised: false
```